**Q: So I've got an Artifact ID and I honestly don't care about older versions, I just want whatever is in it right now. Does Anthropic's Compliance API have a simple way to grab that?**

It does. The Download Code Artifact Content endpoint needs only the `artifact_id` in its path:

```
GET /v1/compliance/apps/code/artifacts/{artifact_id}/content
```

This call streams the Artifact's current content as the response body. Delivery is in chunks with no `Content-Length`, so read the stream through to its end instead of relying on that header for the size. If you later want a particular version, Download Code Artifact Version Content handles that and also takes a `version_id` in its path.